Premature scaling, as defined in Anthropic's Founder's Playbook, means committing to a product path before validating that the path is worth committing to. The playbook says AI has made the trap easier to fall into without noticing, since an agentic coding assistant will generate, test, debug and refactor a codebase around a fundamentally flawed premise with the same enthusiasm it brings to a great idea. Its "prime directive" for the Idea stage, the research phase before building, is keeping sense-making ahead of building.